**Zoom dashboard feedback scopes**

`dashboard:read:meeting_survey` is the granular OAuth scope for the Zoom dashboard endpoint List client meeting satisfaction, according to the scopes reference in the partner-built Zoom plugin in Anthropic's knowledge-work-plugins repository. Four more feedback scopes appear there. `dashboard:read:meeting_feedback` is for Get Zoom meetings client feedback, `dashboard:read:list_meetings_feedback` is for List Zoom meetings client feedback, `dashboard:read:post_meeting_feedback` is for Get post meeting feedback, and `dashboard:read:post_webinar_feedback` is for Get post webinar feedback. All five come with an `:admin` or `:master` suffix.